# Code review: a cleanup script for telemetry destinations on Claude Platform on AWS

A pull request adds a shell script that takes archived workspaces off the workspace list of a telemetry destination, using the beta Remove a Telemetry Destination Workspace endpoint on Claude Platform on AWS. The central request is:

```bash
curl https://aws-external-anthropic.$AWS_REGION.api.aws/v1/organizations/telemetry_destinations/$DESTINATION_ID/workspaces/$WORKSPACE_ID \
    -X DELETE \
    -H 'anthropic-version: 2026-10-21' \
    --aws-sigv4 "aws:amz:$AWS_REGION:aws-external-anthropic" \
    --user "$AWS_ACCESS_KEY_ID:$AWS_SECRET_ACCESS_KEY" \
    -H "x-amz-security-token: $AWS_SESSION_TOKEN" \
    -H "anthropic-workspace-id: $ANTHROPIC_AWS_WORKSPACE_ID"
```

**Signing: approved.** The request goes to the regional `aws-external-anthropic` host, is signed through `--aws-sigv4`, and passes the access key pair, the session token and the `anthropic-workspace-id` header.

**Archived workspaces: approved.** The author asked whether the endpoint accepts them. It does, because an archived workspace can be removed from a destination's list too.

**Handling of 404: change requested.** The script aborts on any status other than 200. The API returns 404 when the workspace isn't on the list, so a second run over the same IDs would stop at the first workspace that was already removed. Log the 404 and continue to the next ID.

**Success check: change requested.** The script discards the response body. A 200 carries a `BetaDeletedTelemetryDestinationWorkspace` object with `telemetry_destination_id`, `workspace_id` and a `type` of `telemetry_destination_workspace_deleted`. Writing those fields to the log records which removals were confirmed.

**Headers: no change.** `anthropic-version` is optional and the script sets it. The other optional header, `anthropic-beta`, takes an array of AnthropicBeta values and isn't sent here.